**Updating preview-era code that changes Claude's tools mid-conversation**

Code written for an early preview of mid-conversation tool changes on the Claude API relies on a deprecated header and deprecated block shapes, so both parts need replacing. The current form puts a block in a system-role message. This Python example surfaces a tool that was declared in `tools[]` with `"defer_loading": True`:

```python
{"role": "system", "content": [
    {"type": "tool_addition", "tool": {"type": "tool_reference", "name": "get_forecast"}},
]}
```

The counterpart that takes a tool away is `tool_removal`. For the beta header, send `mid-conversation-tool-changes-2026-07-01`, the only choice on Bedrock Mantle and Vertex, or `inline-tools-2026-09-15`.